**Set Up Slack Channel (Claude API, beta)**

Set Up Slack Channel is a beta organization endpoint of the Claude API. It sets a Slack channel up for Claude Tag and returns that channel together with its identifier. The method is POST and the path is `/v1/organizations/claude_tag/slack_channels`. Two headers are accepted, and both are optional: `anthropic-version`, a string, and `anthropic-beta`, an array of `AnthropicBeta` values.

```http
POST /v1/organizations/claude_tag/slack_channels
```

```json
{
  "slack": {
    "channel_id": "C0456EFGH",
    "workspace_id": "T0123ABCD"
  }
}
```